The check in the Claude Console came back clean for a sports-scheduling app's bucket. Its developer, who wrote the access roles by hand, takes that as proof that every policy was copied correctly and skips the code review.

A pass doesn't prove that. **Test setup** is the button in the **Connect storage** dialog for Enterprise Frontier Safeguards customer-owned storage, the beta feature that keeps Sealed Safety Data in your own Amazon S3 bucket. It has Anthropic check the bucket, its key, and the roles for Sealed Safety Data, but it reads neither the permissions nor the trust policy of any IAM role.

Anyone who creates the roles through the **Your own tooling** option must do that comparison personally. He should open the CloudFormation template beside his definitions and check both the permissions and the trust policy for each of the seven roles.